**Match and selection actions in Claude Code's `HistorySearch` context**

`HistorySearch` is the Claude Code keybinding context for history search mode. In it, `historySearch:next` (default Ctrl+R) moves to the next match, `historySearch:accept` (Escape or Tab) accepts the selection, `historySearch:cancel` (Ctrl+C) cancels the search, and `historySearch:execute` (Enter) executes the selected command. The last three take effect only in the classic renderer's inline search, a search that covers prompts from all projects.